A served checkpoint can break verification of Anthropic's Access Transparency transparency log (beta) by its form or by its history. On form, it may name the wrong origin, lack a valid signature from one of the keys built into the release, or be a malformed signed note, for instance with a root hash other than 32 bytes. On history, the log may have shrunk or failed to prove it extends the saved checkpoint (both checkpoints and the proof are printed), or one tree size may have two signed root hashes (both checkpoints are printed). `axt-verify` exits `1` in each case.